**What wakes an agent that is waiting on lab simulations**

An engineering team runs long simulations through Claude Managed Agents. A developer has planned a timer that pokes the agent every so often to ask whether anything finished, because she isn't sure what makes it resume.

In a session with async tools, the agent calls tools through short scripts that run on Anthropic's servers. The feature is in beta on select models and is enabled at session creation by setting `async_tools` to `{"type": "enabled"}`. Three things end the agent's wait: a script gives output, a script ends, or a message arrives.

At that point the agent can respond, start more scripts, or wait again. When a simulation script produces output, the agent's wait ends without her timer. A message from an engineer ends it too, and the agent can reply and return to waiting for the simulation.